The deal-tracker skill belongs to the investment-banking plugin in Anthropic's GitHub repository anthropics/financial-services, where it is defined in `plugins/vertical-plugins/investment-banking/skills/deal-tracker/SKILL.md`. It follows several live deals at once and records their milestones, deadlines, action items and status updates. The skill also maintains a deal pipeline view, and it surfaces deadlines that are coming up along with items that are already overdue.